Turning audit findings into tracked work requires a connected project tracker connector. With one in place, Claude is instructed to open one ticket per accessibility finding, recording the severity and the WCAG criterion on each, and to tie the findings to accessibility remediation epics that already exist. The instructions come from accessibility-review, a skill in Anthropic's Design plugin, published in the knowledge-work-plugins GitHub repository.